`claudecode/evals/README.md` is the evaluation framework documentation in the anthropics/claude-code-security-review repository. The main README, under Local Development, directs readers to it when they want to run the security scanner locally against a specific pull request. The `evals/` directory that holds it sits inside `claudecode/` and is described as eval tooling to test Claude Code on arbitrary PRs.